"Where in our AWS account do I find this thing?" asks a support engineer at a piano-lesson scheduling app. She has inherited a setup script that mentions a storage object returned by Anthropic's API, and she has been searching her own cloud resources for it.

The object is an External Storage, the Admin API's term for Anthropic's record of a bucket. It appears in customer-owned storage, part of the Enterprise Frontier Safeguards (EFS) beta, which keeps a workspace's Sealed Safety Data in a bucket in your own cloud account. Two separate things are therefore in play. The Amazon S3 bucket is what her team creates in its cloud account, along with an encryption key and the roles that give Anthropic access. The External Storage is Anthropic's record of that bucket and is not the bucket itself. She works with it through the Admin API.